Asking for a few users' chats in update order does not work in the Compliance API for Claude Enterprise: a List chats request carrying both `user_ids[]` and `order_by=updated_at` is refused. A neighboring pattern, naming users while bounding by `updated_at.*`, is deprecated and gets refused after September 22, 2026. Organization-wide requests (those without `user_ids[]`) have their own trap, because an `after_id` cursor is bound to the sort key it came from and fails when reused with the other `order_by` value. In each of these cases the response is a 400 error.